**Timeline: one GitHub issue in riv2025-long-horizon-coding-agent-demo**

The harness of anthropics/riv2025-long-horizon-coding-agent-demo, meaning the system that runs its coding agent, is a serverless event-driven pipeline. The repository was built for AWS re:Invent 2025 and is archived. These are the stages an issue passes through.

1. **Request.** A user files a GitHub issue.
2. **Approval.** A team admin reacts to the issue with a rocket (🚀).
3. **Detection.** The GitHub Actions workflow `issue-poller.yml`, a cron job, looks for approved issues every 5 minutes.
4. **Dispatch.** `agent-builder.yml` invokes the AgentCore session. The Boto3 script `.github/scripts/invoke_agent.py` does the work of starting it.
5. **Container start.** A Docker container on AWS Bedrock AgentCore runs `bedrock_entrypoint.py`, the entry point and orchestrator.
6. **Agent loop.** `claude_code.py`, the 2000-line agent session manager, runs the loop in which the Claude SDK talks to Bedrock and code is written to disk. The repo is cloned and the agent writes all of the code, so no line of the generated app comes from a human.
7. **Push.** When the agent commits, a Git post-commit hook automatically pushes the work to the `agent-runtime` branch.
8. **Preview.** That push triggers `deploy-preview.yml`, which builds the app and deploys it to S3 and CloudFront. The live preview URL is posted to the issue.

Two more workflows bring the repository's total to five. `stop-agent-on-close.yml` kills the session when the issue is closed, and `deploy-infrastructure.yml` deploys CDK stack changes.